**Q: Naming convention for MCP tools?**

Use clear, descriptive, action-oriented names with a consistent prefix. That is the recommendation of the mcp-builder skill, the guide for building MCP (Model Context Protocol) servers in Anthropic's anthropics/skills repository. Its two examples are:

```
github_create_issue
github_list_repos
```

Both names share the `github_` prefix, and each states an action, creating an issue in one case and listing repos in the other. The skill files this advice under "Tool Naming and Discoverability" and gives the reason: clear, descriptive tool names help agents find the right tools quickly.